A `read:org_audit` or `read:compliance_org_data` key that is bound to a parent organization reaches beyond one Claude Enterprise organization. It can download the files of plugins in members' personal marketplaces in any organization under that parent, as long as that organization has access to the Plugins API. The request names the target organization in the `organization_id` query parameter.